An agent in the Claude Managed Agents beta may rely on MCP tools that need authentication. The OAuth credentials for those tools are stored in a vault, and refreshing the tokens is handled by Anthropic, so the developer does not have to do it. To connect a session to those stored credentials, reference the vault when creating the session by passing its ID in `vault_ids`.